# Troubleshooting: Claude Code says the input is too big

**Symptom:** You pasted a long text or attached images, and Claude Code (CLI, Desktop app or cloud session) reports a size problem. The wording tells you which limit you met.

**`Your message was too long to send to Claude in full, so it was saved to a file for Claude to read.`**
Claude Code wrote your message to a file so that Claude could read it from there. Compare the answer with what you wrote and confirm that every request in the message was handled.

**`Request too large` or `Request too large for the API's 32MB request limit`**
Claude Code gets model responses by calling the Claude API, and that API caps a request at 32MB. Both wordings are request errors that report an oversized request.

**`Image was too large` or `API Error: an image in the conversation could not be processed and was removed`**
Image trouble falls under request errors too. The second wording also tells you that the image is no longer part of the conversation.

**`request too large for this upstream`**
This one appears on a Claude apps gateway session and is an upstream error message, in the same family as `upstream rejected the request`, `upstream rate limit exceeded` and `all upstreams failed (N attempted)`. It looks like the 32MB message but is filed separately. On the same kind of session, `capability_rejected: prompt_too_long` is the exception: it counts as a request error and not as an upstream message.